Customer lifetime value, as the main objective, changes how a single purchase is judged. A sale that ends in a returned product and a support call may lead the customer to abandon the brand entirely, so winning that moment can be a bad outcome. This argument comes from Netomi President Justin Wexler, who added that digital teams are now able to direct how an enterprise's collective judgment shapes millions of individual relationships with customers.